**A coworker mentioned a "prompt generator" from Anthropic. Is that just a library of ready-made templates to copy?**

It was released as a tool that produces prompts with Claude's help. The prompt generator became available in the Developer Console on May 10, 2024, and its purpose was to help you guide Claude to generate high-quality prompts tailored to your specific tasks.

The problem it addressed was the difficulty of writing a good prompt. Say you needed a prompt for sorting customer reviews by topic: you would steer Claude toward that task, and Claude would generate a prompt suited to it. You supplied the direction, Claude did the writing, and the result was specific to the job at hand.